**Q: Testing on `claude-mythos-preview`. Are Mythos and Fable models covered for strict tools, preview included?**

Yes, `claude-mythos-preview` is supported. Strict tool use is the Claude API feature that you enable with `"strict": true` on a tool definition so that tool inputs follow the tool's `input_schema`. In the Mythos family, it works with `claude-mythos-5-2`, `claude-mythos-5-1`, `claude-mythos-5` and `claude-mythos-preview`. In the Fable family, it works with `claude-fable-5-2`, `claude-fable-5-1` and `claude-fable-5`. The feature itself has stable status. Its guarantees, a schema-conforming `input` and a valid tool `name`, hold when the response's stop reason is `tool_use`, so have your test harness check the stop reason before it runs any call.